An auditor reviewing an AI-drafted validation report points to a sentence and asks where the number came from. Bluenote, which builds life sciences agents using Claude, treats that question as central, and Anthropic's case study on the company calls Claude's citation capabilities crucial for regulatory documentation. Bluenote CTO Katsuya Noguchi explained why: "For medical and technical documentation, tracing content back to source data at a granular level is critical for quality control and audits." Citations are what link a statement in the document to the data behind it. Noguchi also described what Claude contributes in practice: "Claude allows us to deliver high quality, reliable outputs that can be traced back to sources for our clients." That traceability is the property the auditor is testing for.